After trying a command-line helper to pick up agent jobs on the newsroom's own hardware, a developer at a regional newspaper considers switching to an SDK helper in Python or TypeScript. His team reaches Claude through Claude Models on Google Cloud (Anthropic managed).

Changing languages won't help. For Claude Managed Agents self-hosted sandboxes (beta), ready-made self-hosted workers ship in the `ant` CLI and in the Python, TypeScript, and Go SDKs, and none of them supports Claude Models on Google Cloud (Anthropic managed).

The supported route is a worker that he writes himself, calling the Environments Work endpoints directly. That worker also needs the roles and permissions listed under IAM permissions for environments, so he grants those before testing. He authenticates it with Google Cloud credentials, since API keys aren't supported on this platform.